**When `output_tokens_details` is `null`**

`output_tokens_details` is the field of `Usage` that breaks billed output down by category in the Claude Agent SDK for TypeScript, available from TypeScript SDK v0.3.228. The whole field is `null` on assistant messages that Claude Code synthesizes. API-error messages are one example. Code should test the field before reaching for the `thinking_tokens` count inside it.

```typescript
function thinkingOrNull(usage: Usage): number | null {
  if (usage.output_tokens_details === null) return null;
  return usage.output_tokens_details.thinking_tokens;
}
```